**SEP-2575: a stateless-first MCP**

SEP-2575, "Make MCP Stateless" (created 2025-06-18, status Final), refactors the interaction model of the Model Context Protocol (MCP) to be stateless-first. It removes the initialization handshake and unbundles that handshake's functions into discrete, stateless components, so clients and servers can exchange the same information without a mandatory cycle that creates state. Metadata that the handshake once negotiated must now travel with every request, which makes each request self-contained. The SEP is a historical record of the design as accepted, and authoritative requirements live in the current MCP specification.